The head of legal operations at a shipping company is tired of explaining the same house positions to every new tool. He wants an assistant that knows how his department negotiates from the first day.

Claude for legal teams lets a team drop in its playbooks and guidelines so that Claude knows the organization and its preferences on day one, and the team can edit and steer at any time. For industry fit, there are legal plugins, which combine tools, skills and integrations to tune Claude to a particular industry. Anthropic says the offering was designed with input from in-house teams, law firms and legal tech partners. It pairs those plugins with legal artifacts, ready-made templates that a team edits to make its own.